A request to delete a Managed Agents session on Amazon Bedrock has to say which session it means. It does so in the URL itself: the session's unique identifier, a string, goes at the end of `/anthropic/v1/sessions/`. For example:

```
DELETE /anthropic/v1/sessions/sesn_011CZkZAtmR3yMPDzynEDxu7
```

That final segment is the `session_id` path parameter, the only one that the Claude API's beta Delete Session (Amazon Bedrock) endpoint takes.